**Briefing for Operating Partners: Ranking and Replays**

**Subject.** `ai-readiness` ("Portfolio AI Readiness") is a skill in the private-equity vertical plugin of Anthropic's anthropics/financial-services GitHub repository. Its job is to find a portfolio's highest-leverage AI opportunities and rank where operating-partner time goes. It reads quarterly updates and financials from multiple companies, identifies each one's quick wins, and merges them into one ranked action list.

**How the list is ordered.** Every leverage point from every company goes into the same stack, judged on three criteria:

1. *Dollar impact*, measured as annualized EBITDA contribution. This adds cost out and revenue lift, then subtracts tool cost.
2. *Speed to value*, counted in months until the first measurable result.
3. *Probability*, which discounts for data quality, change management risk and the capability of the management team.

Ties go to opportunities with under 18 months of hold period remaining, on the reasoning that those "need to move now or not at all."

**What comes after ranking.** The skill describes running one successful play at multiple companies as the highest-leverage move in a portfolio, and calls such a play a replay. Claude scans for three kinds:

- *Same sector, same function.* Two healthcare services companies with manual prior-auth could share one implementation across two deployments.
- *Same tool, different company.* When one company has a working invoice-processing setup, others with enough accounts-payable volume are flagged as fast followers.
- *Shared vendor leverage.* Three companies buying the same tool becomes a pricing conversation.

Each replay is listed with a lead company, which proves it, and follower companies, which copy it.